A 404 in the browser on `/api/channel/*` calls means the Zoom Team Chat demo frontend is using old routes, and the remedy is either updating that frontend or keeping compatibility routes in place. The path that should resolve through the app's routes and reverse proxy is `/team-chat/api/*`, and the demo currently has the pages `/team-chat/user-demo` and `/team-chat/bot-demo`. This check appears as "Confirm App Routes + Reverse Proxy" in the partner-built Zoom plugin's Team Chat runbook.